Two students share an office. One is modelling how a cell's branching shape affects its signalling and needs traced neurons from a particular brain region. The other needs public brain recordings to test an analysis pipeline. Claude Science gives each of them a neuroscience skill, meaning pre-built Python code that, if enabled, lets Claude query an open database directly.

The modeller needs `neuromorpho-database`. It retrieves neuron morphology reconstructions and morphometrics (measurements of shape) from NeuroMorpho.Org, by species, brain region or cell type.

Her officemate needs `openneuro-database`, which finds and pulls datasets from OpenNeuro. These are BIDS-formatted and cover MRI, fMRI, EEG, MEG or PET.

Each student describes the data in plain language, such as a species and cell type or a recording modality, and Claude writes and runs the query, returning results with provenance.